When you want Claude Code to gain a ready-made set of skills, agents, hooks, and MCP servers, the thing to install is a plugin. Installation brings whichever of those components the plugin contains into Claude Code on your own machine. The place you get one from is called a marketplace. This route is open to people who use Claude Code in a terminal, in the desktop app, inside an IDE, or in a cloud session.